Say a Python tool returns a long product manual and you want prompt caching to cover that output. In the Claude API's beta tool runner, built with `client.beta.messages.tool_runner(...)`, walk through the blocks in `tool_response["content"]`, pick those whose `type` equals `"tool_result"`, and add the cache marker to each. The final step passes two arguments, the assistant message first and the changed response second, to `runner.append_messages(message, tool_response)`.

```python
for message in runner:
    tool_response = None
    if message.stop_reason == "tool_use":
        tool_response = runner.generate_tool_call_response()

    if tool_response is not None:
        for block in tool_response["content"]:
            if block["type"] == "tool_result":
                block["cache_control"] = {"type": "ephemeral"}
        runner.append_messages(message, tool_response)

    print(message.content)
```